**Q: Claude Code fetched a file from a connected app, but it's not in my repo. Where did it go?**

Claude Code on your computer doesn't put saved files in your project. With file transfers through connectors (in beta), a file saved from a connected app lands in a `connector-downloads` folder under `~/.claude/projects`, and Claude Code shows you the path. To use the file in your project, ask Claude to copy it there.

That folder isn't permanent storage: by default, Claude Code deletes saved files after 30 days, so copy anything you want to keep. Also check your mode, because nothing is saved while Claude Code is in plan mode.